`GET /usage/current-month` is an Express endpoint in the webhook sample of the Zoom plugin's minutes-calculation guide (anthropics/knowledge-work-plugins). It filters `usageRecords`, the array of completed Video SDK session records, down to those that started on or after the first day of the current month, and returns the period, total sessions, total participant-minutes and the records as JSON.

```javascript
app.get('/usage/current-month', (req, res) => {
  const now = new Date();
  const startOfMonth = new Date(now.getFullYear(), now.getMonth(), 1);
  
  const monthlyRecords = usageRecords.filter(r => 
    new Date(r.startTime) >= startOfMonth
  );
  
  const totalMinutes = monthlyRecords.reduce(
    (sum, r) => sum + r.totalParticipantMinutes, 0
  );
  
  res.json({
    period: `${now.getFullYear()}-${String(now.getMonth() + 1).padStart(2, '0')}`,
    totalSessions: monthlyRecords.length,
    totalParticipantMinutes: Math.round(totalMinutes),
    records: monthlyRecords
  });
});
```